**Tagging a traced Claude API call with a conversation ID (Java)**

A chat backend often serves many conversations through one Anthropic Java SDK client, and each request belongs to a different one. For OpenTelemetry tracing, the conversation ID is supplied per call, in that call's request options. The value goes into `conversationId(...)` on an `OpenTelemetryRequestOptions` builder, which is wrapped in `RequestOptions` and passed next to `params`.

```java
var requestOptions = RequestOptions.builder()
    .openTelemetry(OpenTelemetryRequestOptions.builder().conversationId("conv_42").build())
    .build();
var message = client.messages().create(params, requestOptions);
```